Payment problems reach C# code as a 402 from the Claude API, and the C# SDK defines no exception for that status alone. The way to handle it is to catch `Anthropic4xxException`, which takes in all 4xx responses, and then check its `StatusCode`. Wider nets exist in the same `Anthropic.Exceptions` namespace: `Anthropic5xxException` for the whole 5xx range (500, 504, and 529 among them) and `AnthropicApiException` for any error response at all.

```csharp
// RunRequestAsync is your own method
try { await RunRequestAsync(); }
catch (Anthropic4xxException e) { /* compare e.StatusCode to find a 402 */ }
catch (AnthropicApiException) { /* any other error response */ }
```